Before a leadership meeting, an engineering manager named Wei needs everything that has been said about team size. The comments are scattered across chat channels, planning notes and a hiring dashboard, and he has been pasting them into a scratch document one at a time.

Cowork, the workspace in Claude that connects to his tools, can gather this for him. He can ask Claude to surface all mentions of one project, person or issue across his connected sources, such as Slack, Notion and a dashboard read through Claude in Chrome.

His prompt names the topic and the places to search:

```
What else has been said about headcount planning? Pull from Slack, Notion, and anything on the dashboard related to hiring or team size.
```

The same approach works with a colleague's name or a project title as the topic.